Rafael's migration agent was halfway through its analysis when his laptop rebooted and killed the process. He never saved any identifier for the run, and he doesn't want to begin again.

The Claude Agent SDK wrote the session, the agent's conversation history, to disk automatically, and its continue option can find it without an ID. After a process restart, Rafael sets `continue_conversation=True` in Python or `continue: true` in TypeScript. The SDK then resumes the most recent session in the directory. In Python the option goes in `ClaudeAgentOptions`:

```python
from claude_agent_sdk import ClaudeAgentOptions

options = ClaudeAgentOptions(continue_conversation=True)
```

Because continue picks the most recent session in the current directory, Rafael should run it from the same directory as before. To return to an older session instead, he would need that session's ID and the `resume` option.